**Keeping only a few built-in tools in Claude's context**

An agent built on the Claude Agent SDK may need just a couple of built-in tools alongside its own MCP tools. Naming the wanted built-ins in the `tools` option achieves that: whichever built-ins are missing from the array drop out of Claude's context. MCP tools are not touched and need no entry there. In this TypeScript example, where `weatherServer` is a server returned by `createSdkMcpServer()`, the weather tools stay next to `Read` and `Grep`.

```typescript
options: {
  mcpServers: { weather: weatherServer },
  tools: ["Read", "Grep"]
}
```